After a Java service switches its model from Claude Opus 4.8 to Claude Opus 5, requests that never configured thinking begin to use it. Nothing in the request has to change for this to happen. Claude Opus 4.8 and Opus 4.7 treated a missing `.thinking(...)` call as no thinking, whereas Claude Opus 5 has thinking enabled by default. What the Claude API runs in that case is adaptive thinking, the same mode that `.thinking(ThinkingConfigAdaptive.builder().build())` requests.